**Signing in to a hosted MCP service without configuring credentials**

The first time someone uses an OAuth-protected Model Context Protocol (MCP) server of the SSE (Server-Sent Events) type through a Claude Code plugin, they are asked to authenticate and a browser opens for the flow. Afterwards the tokens are kept in secure storage and renewed automatically. Since Claude Code does this work, an entry containing just `"type": "sse"` and a `url` such as `"https://mcp.example.com/sse"` is sufficient. The plugin-dev plugin's mcp-integration reference labels this method "OAuth (Automatic)".